**Q: Need a lookup: minimum prompt length for caching, per Claude model.**

Shorter prefixes silently don't cache, even with `cache_control`.

| Minimum prefix | Claude models |
|---|---|
| 512 tokens | Opus 5.6, Opus 5.5, Opus 5, Fable 5, Mythos 5, Fable 5.1, Mythos 5.1, Fable 5.2, Mythos 5.2, Sonnet 5.6, Sonnet 5.5, Haiku 5.5 |
| 1024 tokens | Opus 4.8, Sonnet 5, Sonnet 4.6, Sonnet 4.5, Opus 4.1, Opus 4, Sonnet 4 |
| 2048 tokens | Opus 4.7, Mythos Preview, Haiku 3.5 |
| 4096 tokens | Opus 4.6, Opus 4.5, Haiku 4.5 |

Check Anthropic's prompt caching docs before relying on the 512-token row's values.